**A vendor's note forwarded in the middle of a check**

While a pre-payment check runs as an async tool call, your application forwards a vendor's note to Claude in a `user` message. Claude may take the note for the check's outcome, and restricting real results to `tool_result` blocks doesn't rule that out. A log pasted by a user can be misread the same way. On Claude Platform, relayed text calls for two precautions: code that states its origin, and no standalone `user` message for it. The payment itself stays gated by your own code, regardless of Claude's interpretation.